**Clinical Trial Forecast: registry facts built from web search**

Clinical Trial Forecast is a skill in Anthropic's anthropics/life-sciences repository that estimates the probability that a registered clinical trial meets its goal. Its reference file, clinical-trial-forecast/reference/sources.md, allows registry facts to be assembled from web search results in one situation only: the run has no registry connector and no web fetch, but web search is permitted. In that case the facts are gathered as well as the search results allow. Every item built this way is marked, and the forecast report states that it happened.